A customer-managed encryption key (CMEK) is your own key, held in your cloud's key management service, that wraps the data keys Anthropic uses for stored data. Its scope is the workspace on three products: Claude Platform, Claude Platform on AWS, and Claude Models on Google Cloud (Anthropic managed). The relationship is not restricted to one-to-one, since a single key can serve several workspaces. Claude Enterprise works differently, with a key covering the whole organization.